**From a Messages API request to a remote MCP server**

A team with a remote Model Context Protocol (MCP) server can reach it from the Claude Messages API with no separate MCP client in between and no handler code in the application. The feature that makes the connection is the MCP connector, which Claude Platform groups with server tools such as web search and code execution.